# Do and don't: writing the script behind `ant beta:worker poll --on-work`

In a self-hosted Claude Managed Agents environment, `ant beta:worker poll --on-work` spawns a script of yours and sends it the work item as JSON on stdin. These rules apply when that script starts a sandbox container for the session.

**Do** extract the per-session secret yourself. The CLI leaves `ANTHROPIC_WORK_SECRET` unset for the spawned script, and the value sits in the item's `secret` field:

```bash
item="$(cat)"
export ANTHROPIC_WORK_SECRET="$(printf '%s' "$item" | jq -r '.secret // empty')"
```

**Don't** write `$item` or the variable to a log. The JSON contains the secret, and the secret must never be logged.

**Do** pass the secret into exactly one sandbox, the one serving that work item's session.

**Don't** respond to an error about a missing environment key by adding `ANTHROPIC_ENVIRONMENT_KEY` to the container. That key reaches every session in the environment.

**Do** treat such an error as a prompt for two checks. First, confirm that the secret really reached the container. Second, confirm the worker's version, since running on the secret alone takes `ant` CLI 1.32.0, Python SDK 1.5.0, TypeScript SDK 0.125.0 or Go SDK 1.72.0, or later.

**Do** choose the container's entrypoint by what the session needs. `ant beta:worker run` and `EnvironmentWorker(...).handle_item()` are the two choices.

**Don't** use `ant beta:worker run` for a session that attaches memory stores. The CLI worker does not mount them, so `handle_item()` is required there.

**Do** ask whether separate containers are needed at all. `EnvironmentWorker.run()` polls the queue and executes tools in the same process, with no launcher script. A dispatcher that starts a fresh container for each work item is the pattern for giving every session its own container.